A developer for a language school has a Windows bot that plays recorded dialogues into Zoom lessons as though someone were speaking. Teachers report that the sound arrives but keeps glitching, which ruins the listening exercise.

The bot uses a virtual microphone, meaning custom audio sent through the `IZoomSDKVirtualAudioMicEvent` interface of the Zoom Meeting SDK for Windows. The Zoom plugin's send-raw-data guide, in the anthropics/knowledge-work-plugins repository, says audio glitches come from a wrong sample rate, and its fix is to use 48000 Hz.

The guide's required format is PCM, signed 16-bit little-endian, in mono or stereo, at 8000, 16000, 32000, 44100 or 48000 Hz. Five rates appear on that list, but 48000 Hz is the one it names as the remedy for glitches, so the developer switches the dialogue audio to that rate.